Eight programming languages have an Anthropic SDK for Claude Platform: Go, Ruby, Python, Rust, Java, PHP, TypeScript and C#. To open the code for any of them, add the lowercase language name to `anthropic-sdk-` under the `anthropics` account on GitHub. Ruby, for example, leads to `https://github.com/anthropics/anthropic-sdk-ruby`. A C# developer types `csharp` for the suffix and arrives at `anthropic-sdk-csharp`.